Mei starts from an empty folder to write a small PHP script that has Claude suggest titles for her podcast episodes. She has installed Anthropic's library and nothing else, so no package in the project handles sending requests over the network.

The Anthropic SDK for PHP, which provides access to the Claude API from PHP applications, needs an HTTP client that follows the PSR-18 standard. Since Mei's project has no such client yet, she adds Guzzle next to the SDK:

```sh
composer require "anthropic-ai/sdk:^1.25.0"
composer require guzzlehttp/guzzle
```

The second command is only for projects that lack a PSR-18 client. A colleague adding the SDK to an application that already has one installed can skip Guzzle, because the requirement is for a PSR-18 client and Guzzle is just the suggested way to meet it.